`allowNestedModelAccessUnderForceLogin`, the Claude Code key (v2.1.327 or later) that permits `--nested-model-access` on self-hosted runner hosts with a forced login, has managed scope only. Put it in the MDM policy if the machine has one, and otherwise in a managed settings file. When a `policyHelper` supplies the machine's settings, set it in the helper's output. Claude Code ignores the key in server-managed settings and in the HKCU registry. Use it on runner hosts only, since setting it to `true` means the forced login isn't a security boundary.